Session runtime is the time-based charge in Claude Managed Agents, priced at $0.08 USD per session-hour. It is measured to the millisecond and accrues only while the session's status is `running`. Three other statuses add nothing to it: `idle`, in which the session waits for your next message or a tool confirmation, `rescheduling`, and `terminated`. On Amazon Bedrock, AWS bills sessions and this rate doesn't apply.